Most small business owners in the segment Anthropic's Small Business plugin serves have not connected a data provider and are never going to, according to the plugin's own guidance. A prospecting tool that halts until such a provider is available would fail most of the people it is meant for. That is why the plugin's lead-finder skill lists "treating missing Apollo as a blocker" among its gotchas and directs Claude to go ahead with the prospect list when Apollo is absent.